One rule for the whole GitHub organization may look convenient when setting up Workload Identity Federation (WIF) for the Claude API, but it carries a real risk. All repositories would match, and unless `ref` is constrained, so would pull-request runs from forks. Being able to open a pull request against any of those repositories could then be enough to get a federated Anthropic token. The setting that causes this is a lone `subject_prefix: "repo:your-org/*"`, and the remedy is a `match` block scoped as tightly as the use case allows.